Which model runs web searches in Claude Code, and which model summarizes the results, became something a user can choose in version 2.1.349. The choice is made through a single environment variable that applies to the searching and the summarizing alike. Its name, as given in Anthropic's changelog for that release, is:

```
CLAUDE_CODE_WEB_SEARCH_MODEL
```